One scope in Claude Platform Linked billing (beta) tolerates no company in a request and offers no second chance after removal. Put it in a pushed authorization request next to `offline_access` or `billing:attribution`, and the result is an `invalid_scope` error. Take it off the OAuth app's **Permissions** tab, and the app can never have it again. Apps created before `billing:attribution` existed are the ones that can have this scope, the deprecated `org:billing_attribution`.